Near-identical cleanup rules annoy a developer at an online chess academy, who plans to merge them into three or four on the bucket behind a Claude-based game annotator.

She should leave the list alone. The Terraform file for a customer-held Amazon S3 bucket under Enterprise Frontier Safeguards (EFS) defines eleven lifecycle rules. A bucket that lacks a required rule, or gains an extra expiry rule, fails "Test setup" (the Claude Console's check of the bucket and roles) or a later check.

Nine rules filter on a prefix. Two have an empty filter and cover the whole bucket. `anthropic-expire-delete-markers` sets `expired_object_delete_marker = true`, and the other aborts unfinished uploads 7 days after they start:

```hcl
rule {
  id     = "anthropic-abort-incomplete-multipart"
  status = "Enabled"
  filter {}
  abort_incomplete_multipart_upload {
    days_after_initiation = 7
  }
}
```

The one lifecycle value that she may choose herself is the variable `review_expiry_days`.